Same resource or new resource: that placement choice sets the scope of a migration between Hosted on Azure and Hosted on Anthropic for Claude in Microsoft Foundry. Inside the existing Foundry resource, the endpoint URL and authentication stay as they are, and only the deployment name in `model` changes. With a newly created resource, the application's endpoint and credentials must also be updated to point to it.